**Q: Surely every Anthropic SDK finds the region the same way for Claude in Amazon Bedrock? I want one paragraph in our runbook to cover them all.**

You'll need an exception for Java. For the other SDKs, one rule holds: pass the region when you create the client or set `AWS_REGION`, and if you do neither, the client tries `AWS_DEFAULT_REGION`.

The Java SDK doesn't make that fallback attempt. It reads the environment only when you call `BedrockMantleBackend.fromEnv()`:

```java
AnthropicClient client = AnthropicOkHttpClient.builder()
    .backend(BedrockMantleBackend.fromEnv())
    .build();
```

That method uses the default AWS Region provider chain, which also checks your AWS config file and EC2 instance metadata. Without the `fromEnv()` call, a Java client for the `bedrock-mantle` endpoint doesn't consult the environment.